**Q: I'm a product manager with no SQL, so I'm curious. At Anthropic, the Claude Cowork data tooling is limited to finance analysts, isn't it?**

No. Anthropic's finance and strategy team shipped a company-wide data skill that anyone at Anthropic can install. The guide "How teams at Anthropic use Claude Cowork" calls this skill the team's "true unlock."

According to the guide, the skill knows the data warehouse's schema, its naming conventions and the quirks of its tables. A product manager or a sales manager can therefore ask the warehouse a question without knowing SQL, and without knowing "which of seventeen tables" holds the number they need.